**Axis Pairs in the Market Researcher's Frameworks Reference**

A 2x2 matrix is a grid formed by crossing two dimensions, called axes, to produce four quadrants. Drawing one starts with choosing the two axes. Anthropic's GitHub repository anthropics/financial-services, titled Claude for Financial Services, contains a short list of common choices. It sits in the competitive-analysis skill of the Market Researcher agent plugin, in a file called "Frameworks Reference" at `plugins/agent-plugins/market-researcher/skills/competitive-analysis/references/frameworks.md`.

Under the heading "2x2 Matrix: Common Axis Pairs by Industry", the file covers five industries: Technology/SaaS, Consumer/Retail, Financial Services, Healthcare and Industrial. Each receives two pairs, which makes ten in total. A pair is written with a multiplication sign between its two axes.

Technology/SaaS comes first. One of its pairs crosses product breadth with customer segment, and the other crosses integration depth with geographic reach.

Consumer/Retail follows. Its first pair is price point × product range. Its second is online × offline presence, in which both axes measure presence, each in a different channel.

The third entry is Financial Services, the field that the repository itself serves. Here the file sets product complexity against customer sophistication, and scale against specialization.

The first pair of each of these three industries includes an axis about the product: breadth for technology companies, range for retailers and complexity for financial firms. The partner axis differs. It describes the customer in Technology/SaaS (segment) and in Financial Services (sophistication), while in Consumer/Retail it is the price point.